An administrator taking stock of one Bundle in Claude Tag might want the full set of credentials, one specific credential, or a new one. The beta Claude Tag API, open only to Claude Enterprise organizations, has a request for each, under `https://api.anthropic.com/v1/organizations/claude_tag/bundles/{bundle_id}`:

- The full set arrives as a paginated list from `GET /credentials`.
- One known credential comes from `GET /credentials/{credential_id}`.
- A new credential is added, and returned, by `POST /credentials`.